What happens to a reply that lands while the Claude API is still writing a summary? The summary knows nothing of it, so the application keeps it and places it directly behind the summary block. The result is one `assistant` message followed by another, and that is accepted because the block remains first. Everything positioned after the block reaches Claude unaltered. This is how on-demand compaction (beta header `compact-2026-09-04`) treats turns newer than its `compaction` block, and compaction in the background is built on the same behavior.